Devon handles employee communications for a retail chain, where thousands of chat messages and emails go by each week. He cannot tell which ones deserve a place in the all-staff recap, and he wonders what signals Claude would go by.

Two rules of thumb come from the company newsletter guide in the internal-comms skill of Anthropic's anthropics/skills GitHub repository. In Slack, Claude is told to look for messages in channels with lots of people that have lots of reactions or lots of responses within the thread. In email, it is told to look for things from executives that discuss company-wide announcements.

Both rules apply if Claude has access to those tools. By these measures, a heavily discussed post in a large channel is a candidate for Devon's recap, and so is an executive's email announcing something to the whole company.